A Zoom access token expires after about 1 hour, according to the OAuth 5-Minute Preflight Runbook in the partner-built Zoom plugin for Claude. Under its token lifecycle step, the runbook also says that when a token refresh fails, the integration should handle the failure by falling back to re-authorization.